**Q: Our backend integrations all use the OAuth `client_credentials` flow. I figured Claude could connect to our remote MCP server the same machine-to-machine way. Can it?**

A: No. Claude's OAuth client doesn't support a machine-to-machine `client_credentials` grant for remote MCP servers. The alternative is Anthropic-held client credentials, the authentication type named `oauth_anthropic_creds`. It is still OAuth 2.0, but it is consent-gated instead of running purely between machines. The type is supported, and you set it up by entering your client in the developer portal. Plan for that consent step when you design the connection, since your existing `client_credentials` flow won't carry over to claude.ai, Claude Desktop, Claude mobile, Claude Code, or Cowork.